Consider a Claude Managed Agents session in which two threads stop at the budget cap. One has more to do and goes idle with `budget_reached`. The other completed its turn with the very request that crossed the cap, so it shows `end_turn`. Both values arrive in per-thread `session.thread_status_idle` events, which are the earliest stream sign of the pause. Since those values can differ from the session's state, the reliable test is the `stop_reason` of the session itself.